**Q: Before we ship a higher effort level for our Claude Opus 5.5 code-review agent, is there a side effect on the UI? It lists what the agent says it's doing ahead of each tool call.**

**A:** Yes, expect that list to thin out. The notes you display are progress updates, a Claude API beta that you read with `display: "updates"` and the `thinking-display-updates-2026-08-18` header. Claude Opus 5.5 writes them less often at higher effort, so your interface has fewer to show. Long chains of tool calls reduce them too.

To get more updates at the new level, ask for them in the system prompt, or use the "Reminding a quiet agent to send progress updates" example, which sends a turn-scoped system message requesting one. Your UI should still handle tool calls that have no update, because Claude can skip any of them.